**Sorting Claude Managed Agents operations into viewer, editor and admin roles**

A team building its own admin console on the Claude Managed Agents beta API gives staff three roles. The roles are the console's invention; the operations are the API's. Several operations share a path, so each rule pairs a path with an HTTP method.

**Viewer: read-only calls**
- ListEnvironments, `GET /v1/environments`, and GetEnvironment, `GET /v1/environments/{environment_id}`.
- ListResources, `GET /v1/sessions/{session_id}/resources`, and GetResource, `GET /v1/sessions/{session_id}/resources/{resource_id}`, which show what is attached to a session.
- GetThread, `GET /v1/sessions/{session_id}/threads/{thread_id}`. A thread is one subagent's event stream in a multiagent session, and this call exposes its `status`, `stats`, `usage`, `parent_thread_id` and `agent` snapshot.

**Editor: calls that change things**
- CreateEnvironment, `POST /v1/environments`.
- UpdateEnvironment, `POST /v1/environments/{environment_id}`, on the same path that viewers read with `GET`.
- UpdateResource and DeleteResource, which are `POST` and `DELETE` on `/v1/sessions/{session_id}/resources/{resource_id}`. DeleteResource removes the resource from the session.

**Admin: the step with no way back**
- ArchiveEnvironment, `POST /v1/environments/{environment_id}/archive`. It turns the environment read-only and bars new sessions from referencing it, while sessions already using it carry on. Since there is no unarchive and the state is terminal, the console asks for a typed confirmation.

One implementation detail matters when matching routes. A prefix rule that lets editors `POST` to anything starting with `/v1/environments/{environment_id}` would also admit the `/archive` path. The team therefore matches full paths, keeping UpdateEnvironment with editors and ArchiveEnvironment with admins.